**Q: We're retiring a nightly report agent. I figured that when we revoke its Google Cloud access, the schedule dies along with it. Anything else to clean up?**

The schedule survives. On Claude Models on Google Cloud (Anthropic managed), a Claude Managed Agents (beta) scheduled deployment, the resource that starts sessions on a schedule, isn't stopped by revoking Google Cloud access. You need to act on the deployment directly, and you have two options:

- **Pause it.** No new scheduled runs start, but manual runs remain possible.
- **Archive it.** The schedule ends permanently, which suits a retirement like yours.

Neither option affects a session that has already started. If tonight's report is underway, it continues until you send that session a `user.interrupt` event by itself.